# Design note: reacting to change with Claude Code hooks

Claude Code hooks are shell commands bound to lifecycle events, and a `matcher` selects which occurrences of an event run the hook. "Something changed" maps to different events depending on what changed, so the design starts by naming the thing being watched.

**Every file Claude touches.** A tool-name matcher of `Edit|Write` is incomplete for this goal, because Claude can create or modify files through shell commands as well. Where a hook has to see all changes (compliance scanning and audit logging are examples), two designs work:

| Design | Granularity | Mechanism |
| :- | :- | :- |
| `Stop` hook | once per turn | scans the working tree |
| tool hook that also matches `Bash\|PowerShell` | per call | script runs `git status --porcelain` to list modified and untracked files |

The per-call design needs both shell tool names, since `Bash` by itself is insufficient.

**A known file, regardless of the writer.** `FileChanged` runs when a specific file changes on disk. Its matcher holds literal filenames, so `.envrc|.env` watches those two files.

**Configuration.** `ConfigChange` filters on the configuration source: `user_settings`, `project_settings`, `local_settings`, `policy_settings` or `skills`.

**Loaded instructions.** `InstructionsLoaded` filters on the load reason: `session_start`, `nested_traversal`, `path_glob_match`, `include` or `compact`.

**Added directories.** `DirectoryAdded` filters on how the directory was added: `slash_command` or `register_repo_root`.